Terminal checks in a Claude Managed Agents reconnect are the tests for `session.status_terminated` and `session.status_idle` that end the live loop. They run for every event that has an ID, including one already seen. A terminal event may be in the `events.list()` history and then come again on the stream. If the seen-ID test skipped it, the loop would never exit.

```ts
// TypeScript, inside the live loop
if (!seenEventIds.has(event.id)) {
  seenEventIds.add(event.id)
  handle(event)
}
if (event.type === 'session.status_terminated') break
if (event.type === 'session.status_idle' && event.stop_reason.type !== 'requires_action') break
```

`seenEventIds` is the set of handled IDs, and `handle` is application code.